`default_config: {defer_loading: true}` is a setting on Claude Platform's MCP connector that defers an MCP server's toolset, so the definitions load only when needed.

```text
default_config: {defer_loading: true}
```

Anthropic tried it on a public GitHub MCP server with an earlier Claude model, and the run cost fell while accuracy stayed the same. Include the tool search tool in the same request: when the toolset was deferred and tool search was absent, no run called any of the server's tools.